# Worked example: a channel manager sets up #data-team

Priya is the channel manager for #data-team. In Claude Tag (Claude working in Slack channels), that Enterprise role means an Owner or Claude Tag admin delegated the channel's setup to her.

She begins by creating an access bundle for the channel. Its page shows `What's in it` (connectors, repositories, domains, and plugins, each added with `Add`), `Where it applies`, and `Instructions`, text that travels wherever the bundle applies. `Where it applies` lists every place the bundle reaches and is the part to check before editing a shared bundle.

Priya adds a BigQuery connection and a plugin. The bundle's repositories, domains, and instructions are outside her role. She can write the channel's own instructions and pick its default model. From the channel's `Configure` page she also adds a repository that her own GitHub account is an admin of. Organization and workspace settings are read-only for her, and pairing a workspace is unavailable.

Everyone in #data-team now has the same capability through the channel's connection, so a shared BigQuery report doesn't depend on who tagged Claude. A member's own connectors can additionally help with that member's own task, with their approval.

Later, a teammate asks Claude Tag in Slack to change `How Claude participates` to `Only when @-mentioned`. It declines, because `Channel member edits` is `Block` on the workspace's page. That value, set there or on the Slack page, also makes `Configure` read-only for members in every channel below. As channel manager, Priya can still change `How Claude participates`, the instructions, and the default model.